A note that an agent harness puts inside a tool result, or directly after one, may be taken for a prompt injection by some models on the Claude API. The harness here is the application code driving the loop. This matters whenever the application wants to tell the model that its next call is the last, or how much time has passed. Before adding such a signal, a developer checks how the specific model in use treats text in that position.